**What do I stand to lose when I manually stop a sandbox on self-hosted Claude Managed Agents? I'd like to look at what it wrote afterward.**

Two kinds of data are at risk. The first is files: when the session has already ended, stopping its sandbox can delete the session's files. On Kubernetes, `/workspace` can likewise disappear along with a pod that shows `Terminating`. So make the decision about copying the session's files before you stop anything.

Copying has a cost, because the sandbox's code continues to run for as long as the copy takes. With a sandbox you distrust, weigh the files against that extra running time.

The second is memory. Any memory edits that the worker hasn't uploaded yet are lost in a manual stop.